**I thought that from a normal Manual-mode session in Claude Code, I could give a subagent `permissionMode: bypassPermissions` and let it skip prompts. It keeps prompting. What did I miss?**

With the main conversation in `default` (Manual) or `dontAsk` mode, a subagent usually does run in the `permissionMode` it sets, but `bypassPermissions` is an exception. The subagent stays in the main conversation's mode, so in Manual mode it prompts you. This exception requires Claude Code v2.1.267 or later.

A similar fallback applies to `auto`. If auto mode isn't available to the subagent, for example because a settings file sets `disableAutoMode` or because the subagent's model lacks auto mode support, the subagent keeps the main conversation's mode. These two are examples of such cases and may not be the only ones.